Work on a Zoom sub account's SIP trunks spans several APIs: List SIP trunks, Assign SIP trunks, Delete a SIP trunk, Get SIP trunk configuration, Assign SIP trunk configuration, Assign numbers, List SIP trunk numbers and Delete all numbers. Related calls handle internal numbers (add, list, update, delete) and internal call-out countries (add, list, delete). The classic OAuth scopes reference in the Zoom plugin's oauth skill places every one of these under `sip_trunk:master`, described as "View and manage sub account's SIP trunk information".